Each skeptic reviewer in the Claude Code Migration Kit's dependency-map prompt, one of two reviewers verifying the map, checks 20 files. Half are random, with the two reviewers drawing from non-overlapping halves of the file list. The other half are adversarial, and the categories are divided: one reviewer gets the largest and most macro-heavy files, while the other gets platform-specific variants and generated files, the latter to confirm that the script excludes them.